**Planning note: Config page changes in Claude for Government releases 2026.11.17.1 and 2026.11.19.1**

The **Config** page holds the settings that administrators apply to members. Two releases added settings, widened one range, and removed most of one option.

*New settings that start off.* Release 2026.11.17.1 added three settings, and none of them does anything until it is turned on. **Design in Claude Desktop** and **Slides in Claude Desktop** were released in beta and let members make designs and slide decks with Claude. **Export and import between computers** lets members carry their Claude Desktop data to another computer in a zip file, and it requires Claude Desktop 6.6395.0 or later. A rollout of that setting should include a check of app versions.

*A wider timeout range.* The same release raised the longest **Session idle timeout** that a tenant administrator can set from 96 hours to 28 days, which is 40,320 minutes. The change reached stored values too: a value above 96 hours that was already saved began to take effect, up to 28 days. A tenant with such a value should confirm that it still wants it.

*Fewer places to lock.* Release 2026.11.19.1 removed the lock option from an organization's group settings. Three lists kept it:

- **Allowed connectors**
- **Approved plugin sources**
- **Blocked plugin sources**

Values and locks saved before that release stayed as they were, and a saved lock can still be removed. Removing one from a group setting outside those three lists deserves care, because the option to lock is no longer offered there.